# Reply to a product manager: what to settle before we create user profiles on AWS

Hi Dana,

You asked whether we can start creating user profiles for the non-promptable offering we plan to run on Claude Platform on AWS. My answer is to wait, for the reasons below.

First, a term. When we offer Enterprise Frontier Safeguards (EFS) to our own customers, the requirements call them end customers. Most of what we owe depends on whether the offering is promptable or non-promptable.

Your draft assumes we can serve every end customer and put nearly all of them under one shared user profile. That arrangement is described for non-promptable offerings on Claude Platform. Claude Platform on AWS is treated as a cloud platform, and for a non-promptable offering on any cloud platform the instruction is to ask our account team which requirements apply, and to do so ahead of creating user profiles. I'll send them the question today.

If a shared profile does turn out to be available to us, the plan should state its downside. Everyone under it shares its standing: should the profile be restricted or banned, each end customer it covers feels the effect.

Last, your draft lists zero data retention (ZDR) in the same row as EFS. Please split them. The promptable and non-promptable requirements apply when we offer EFS. For ZDR, the place to begin is checking which end customers are eligible, so it needs its own line in the plan.

Thanks,
Marcus